A founder of a small software company keeps her customer records in a CRM, a customer relationship management system, and spends much of her day talking to Claude about other work. She wonders whether she could simply ask Claude about those records in ordinary sentences.

If her CRM is Clarify, there is an integration for this. Clarify is listed in the plugins section of the Claude marketplace, at claude.com/marketplace/plugins/clarify, with the tagline "Query your CRM. Create records. Ask anything." The listing describes connecting Clarify to Claude and working with the CRM using natural language, so her requests are written as conversation. To start, she opens the listing page, which carries an "Add to Claude" link, and connects Clarify. The listing closes with the line "Stop clicking through interfaces. Just ask what you need."